Town-council meetings run for hours, and Tomás is building a civic app that condenses the minutes. He wants the agent's settings and instructions together in one readable document that he can edit like prose.

With `ant apply` (`ant` CLI 1.30.0 or later), a Claude API agent can be a single Markdown file. The frontmatter, the block between the `---` lines, carries the agent's configuration. Everything below it becomes the system prompt. He saves this as `agents/summarizer.md`:

```markdown
---
name: Summarizer
model: claude-opus-5-6
---

You are a helpful assistant that writes concise summaries.
```

Then he applies it:

```bash
ant apply agents/summarizer.md
```

Nothing in the file says that it is an agent. `ant apply` infers the kind from the path, and here the `agents/` directory supplies that signal. In an interactive terminal, Tomás sees the plan and approves it before the agent is created.